A product designer at a real estate software firm wants a place to build and test with Claude, and to keep track of the agents her team creates. Because the firm reaches Claude through its AWS account, she asks whether that kind of workspace comes with it.

Customers of the Claude Platform on AWS get access to the Claude Console, which is Anthropic's development environment for building and testing with Claude. The Console includes management for agents, skills, environments, vaults and observability tools, and Anthropic says it includes more besides. The designer can do her building and testing there, and her team can manage its agents and skills in the same environment. Anthropic listed Console access among what was included when the Claude Platform on AWS became generally available on May 11, 2026.